With no existing test able to run on Python 3 and the required packages refused by the test machine's package index, the code-modernization plugin for Claude Code reported the situation and made no claim of a pass. It had found that just 3 files in roughly 19,000 lines failed to compile on Python 3, so the job counted as an uplift, meaning a newer version of the same technology, and not a rewrite. The codebase in this Python 2 to 3 trial was beets.